Volunteers who install an open-source genealogy tool supply their own Claude API key and type in a model name. Setup mistakes all produce the same unhelpful "request failed" dialog, and the maintainer gets bug reports for typos. The Anthropic Python SDK already separates these mistakes into four exception classes, so the dialog can say what to fix:

```python
try:
    response = client.messages.create(...)
except anthropic.BadRequestError as e:
    print(f"The request was malformed: {e.message}")
except anthropic.AuthenticationError:
    print("That API key is invalid.")
except anthropic.PermissionDeniedError:
    print("This key lacks the required permissions.")
except anthropic.NotFoundError:
    print("Check the model name or endpoint.")
```

An invalid key lands in `anthropic.AuthenticationError`, while a key missing the needed permissions lands in `anthropic.PermissionDeniedError`. A misspelled model or wrong endpoint raises `anthropic.NotFoundError`. For `anthropic.BadRequestError`, the detail worth showing is in `e.message`.